**"Click Submit" was not specific enough**

An instruction like "click Submit" can send a computer use agent on the Claude API to the wrong control altogether, especially when something similar-looking is close by. In this kind of error the likely culprit is the wording or the look-alike neighbors, so the prompt is what to revise. Split the task into smaller steps, and describe the target by appearance and location: "the blue Submit button in the bottom-right". Wording that locates an element this way is called a positional prompt.